# The Streaming Skills Plugin

The Streaming Skills Plugin is an entry in the Claude plugin marketplace on claude.com. Its listing describes it as "Skills for streaming application developers, covering Kafka and Flink client libraries and Schema Registry". The intended audience is therefore developers who build streaming applications, and the stated subject areas are Kafka client libraries, Flink client libraries and Schema Registry.

## The Confluent skills

The listing names these Confluent skills, each with its own short description:

- `confluent-cloud-cdc-tableflow`
- `confluent-cloud-flink-sql`
- `confluent-cloud-provider-integration`
- `confluent-skill-creator`
- `confluent-skill-reviewer`

## Two skills that involve Flink

Flink appears in the descriptions of the first two skills, in a different role each time.

In `confluent-cloud-cdc-tableflow`, Flink is one of three components. The skill sets up end-to-end pipelines on Confluent Cloud for Change Data Capture, abbreviated CDC. Debezium source connectors are used in the pipeline, Flink handles transformation, and Tableflow provides data lake integration. JSON_SR and Avro are among the formats that the skill supports.

In `confluent-cloud-flink-sql`, the Flink SQL itself is the subject. The skill writes and debugs Flink SQL that runs on Confluent Cloud. While doing so it enforces what the listing calls the "CC-vs-Apache-Flink (OSS) dialect boundary", meaning the line between the dialect of Confluent Cloud (CC) and the dialect of open-source Apache Flink. One situation that calls for this skill is a working directory that is a Confluent Cloud Flink workspace.